**Q: `runner_pool_restricted`. What triggers it?**

Two kinds of request trigger it in the Claude Tag API (beta, Claude Enterprise organizations only), and both return a `400`. The first puts a Slack channel or workspace on a restricted pool, meaning a self-hosted runner pool that only some members may use. The second changes or clears the environment (`environment_id`) of a channel or workspace that's already on such a pool.

One case carries a different code. When the refused request also set the channel up, `error_code` is `slack_channel_set_up_settings_refused` instead, so a handler that covers new channels should check for both. Moving a level onto or off a restricted pool is done by an organization owner in claude.ai.